Players of an online chess club set a preferred language in their profile, yet the coaching bot on Claude Opus 5.6 never sees that setting. Many messages are just move notation such as "Nf3 d5", which gives little hint of a language.

When users pick a language at runtime, interpolate that choice into the system prompt instead of relying on Claude to infer it from the message. In the Python SDK:

```python
import anthropic

client = anthropic.Anthropic()
language = "Italian"  # from the player's profile

message = client.messages.create(
    model="claude-opus-5-6",
    max_tokens=1024,
    system=f"Always respond in {language}, regardless of the language the user writes in.",
    messages=[{"role": "user", "content": "Nf3 d5"}],
)
```

The club also relays chat between opponents. Translation between two specific languages calls for naming both of them: `Translate the user's message from German to Korean. Respond with only the translation.`